**`crossSessionInbound` and `dialogExpiry` settings**

`crossSessionInbound` and `dialogExpiry` are settings that version 0.3.224 of the Claude Agent SDK for TypeScript added for cross-session messaging. With that release, messages sent to a session running with bypassed permissions were held for the user's approval, and messages to other sessions were auto-delivered. Version 0.3.224 also added a marker to the `task-notification` member of `SDKMessageOrigin` for notifications raised by a cross-session `SendMessage`:

```ts
subkind: 'peer-send-message'
```